**`thread` or `always_awake` on a channel that lacks the mode**

`{"type": "thread"}` asks Claude to start a thread session under each new top-level message from a workspace member, and `{"type": "always_awake"}` asks it not to stop reading the channel on its own. Sent as `reply_mode` to a Slack channel where the mode isn't available, either returns `400` from the Claude Tag API (beta, Claude Enterprise organizations only). One exception exists: the `400` doesn't occur when the channel already stores that same mode.